Repositories that a Claude Code agent proxy profile may read without writing are reported separately from its read-write grants. In the Compliance API's `ccr_agent_proxy_profile_created` activity, a `github_access` entry keeps them out of `repos` and `repo_ids` and does not count them in `repo_count`. Their complete number is in `read_only_repo_count`, a field omitted when the profile has no such repositories. Their numeric GitHub repository IDs, capped at 100, are listed in `read_only_repo_ids`.